`skill_display_name`, the human-readable name field in the Claude API's Get Skill Usage response (`GET /v1/organizations/analytics/skills`, Claude Enterprise plan, `read:analytics` scope), follows two formatting rules. Plugin skill names are shown without their 'plugin:' prefix. The literal 'unknown' bucket row receives a fixed label, 'Unknown skill'. Both rules concern what this display field shows for a row.